Listing the files on his handheld, a robotics club mentor sees several names outside the apps folder and wants to explain them to his students before anyone edits them.

In the Cardputer Buddy app bundle for the M5Stack Cardputer-Adv, described by the cardputer-buddy skill in the cwc-makers plugin, the files at the top of `/flash/` have these roles:

```
/flash/
├── main.py              launcher menu (replaces UIFlow's boot flow)
├── buddy_*.py           shared libs (BLE, UI, state, protocol, chars)
├── burst_frames.py      sprite frames
└── apps/
```

`main.py` is the launcher menu, and it replaces the boot flow of UIFlow, the firmware that setup flashes as UIFlow 2.0. The files matching `buddy_*.py` are shared libraries covering BLE, UI, state, protocol and chars. `burst_frames.py` holds sprite frames. The apps themselves live one level down, in `/flash/apps/`.